Anthropic's case study on cubic, a code review platform that uses Claude, describes two problems that AI coding created. First, traditional code review processes were designed for human-written code and couldn't handle AI's rapid output. Second, developers began trusting AI-generated code without proper review, assuming it was correct. The case study says the resulting quality and oversight problems were ones that existing tools couldn't address.